**`org_domain_verified`**

`org_domain_verified` is an activity type in the Claude Compliance API feed at `GET /v1/compliance/activities`. The matching object, `OrgDomainVerified`, records that an organization domain was verified. Its `domain` field holds the email domain that was verified for the organization. That field is an optional string and can also be null. An excerpt, with `actor` and the other fields omitted:

```json
{
  "type": "org_domain_verified",
  "domain": "example.com"
}
```